Aiko rewrote one skill in her Claude Code plugin, and the overall test result still looks healthy. She suspects that the average hides a prompt or two where Claude now does worse with the plugin than without it.

The case cards in the HTML report from `claude plugin eval` (Claude Code v2.1.269 or later) show this. The report, `report.html`, has one card per test case. Each card gives the case's own with-plugin score and its own `Δ`, the with-plugin score minus the score from baseline runs without the plugin. A tick on the score bar marks the threshold, the score that a case needs in order to pass.

When a case's `Δ` is negative, its card gets a red left edge. Aiko can scroll the report and stop at the red edges to find the regressions without comparing numbers card by card.